Before a regional newspaper agrees to pay for the Claude usage of a headline-suggestion plugin, its editor wants a ceiling on what the plugin can cost each month. The plugin's developer is about to build a usage counter that shuts off access.

Linked billing, in beta on the Claude API, already gives the customer this control. When the newspaper approves the developer's OAuth app, it can set a monthly spend cap for that app. Once the cap is reached, the Claude API refuses requests billed to the newspaper.

A second limit has the same effect: if the newspaper's Claude organization reaches its own monthly spend limit, those requests are refused too. In neither case does Anthropic charge the developer instead. The plugin therefore needs handling for refused requests, even when the customer's cap for the app hasn't been hit.